**Giving one PHP request more attempts than the default**

An overnight summarization call may deserve more than the two retries that the Claude API PHP SDK makes by default. The count can be raised for that request alone, since `create()` and the other methods take the same options array that the client constructor takes. The array is `requestOptions:` and the key is `'maxRetries'`. Constructor arguments named `maxRetries:` or `timeout:` don't exist on `new Client()`.

```php
$message = $client->messages->create(
    model: 'claude-opus-5-6',
    maxTokens: 1024,
    messages: [['role' => 'user', 'content' => 'Hello']],
    requestOptions: ['maxRetries' => 5],
);
```